A shell script at a vineyard publishes the harvest-log plugin from the command line. Its author went looking for a flag that stops automatic resends, found none, and then saw a run end in a `409` that carried no `error_code`.

The `ant` CLI has no such flag: it sends failed requests again by default, and no option turns that off. As with the SDK, only the last response is visible. An earlier attempt inside the same command might have stored the upload through the Claude Platform Plugins API, even when the final response would ordinarily mean that nothing was stored.

Two final responses call for a check before any resend: a `429`, and a `409` with no `error_code`. In both cases, find out whether the upload was stored first, because a duplicate version cannot be deleted on its own.